**When a credential helper fits Claude Desktop on 3P**

The credential helper, an executable that prints an inference token to stdout for Claude Desktop on 3P, is meant for token sources that the app's built-in interactive sign-in options don't cover. Three cases fit: the token is issued by an internal secret broker, it is produced by a CLI, or it comes out of an SSO flow that the built-in options can't handle.